**Q: Some older files under `~/.claude/backups/` seem to have been cleaned up, and I didn't delete them. Could Claude Code have done that?**

It could have. Claude Code has a retention sweep governed by the `cleanupPeriodDays` setting, and version 2.1.117 (April 22, 2026) extended that sweep to three more directories:

```text
~/.claude/tasks/
~/.claude/shell-snapshots/
~/.claude/backups/
```

These locations were added to what the sweep already covered. From that release, tasks, shell snapshots and backups stored in those folders fell under the same `cleanupPeriodDays` retention. Run `claude --version` to check whether your installation is at 2.1.117 or later.